A copy chief at a magazine notices that her fact-sheet instructions load, but the checking steps seem to get skipped. The steps are already short, clearly worded and placed at the top.

Anthropic's "The Complete Guide to Building Skills for Claude" lists model "laziness" as a common cause when a skill loads but its instructions aren't followed. The suggested remedy is to add explicit encouragement, such as this block:

```
## Performance Notes
- Take your time to do this thoroughly
- Quality is more important than speed
- Do not skip validation steps
```

Placement matters. The guide notes that adding this to user prompts is more effective than adding it to SKILL.md, the skill's main file. The copy chief therefore pastes the three lines into the message that she sends when requesting a fact sheet, and she asks her editors to do the same.